**tres-wallets-upload: CSV without an `address` column**

The tres-wallets-upload skill in the TRES Finance plugin for Claude Code onboards on-chain wallets and exchange accounts into Tres Finance, and it accepts wallet lists as CSV or Excel files. Its recovery rules cover a CSV that has no `address` column. In that case the skill tells Claude to ask the user to map which column contains the wallet address.